**Q: My notes say tool use in the Anthropic Python SDK is a beta feature. Is that still accurate?**

Those notes describe a short period in spring 2024. Tool use entered the Anthropic Python SDK as a beta in version 0.23.0 (2024-04-04). Version 0.26.0 (2024-05-16) extended it with the `tool_choice` parameter, image blocks inside `tool_result.content`, and streaming for `tool_use` blocks. Two weeks later, version 0.27.0 (2024-05-30) made tool use generally available, including on third-party platforms. The beta label therefore applied from 0.23.0 through 0.26.0, and 0.27.0 is the first release with generally available tool use.